A Messages API response with `stop_reason` set to `refusal` signals that a safety classifier declined the request. On Google Cloud this feature is available for 12 models: Claude Fable 5.2, 5.1 and 5, Claude Mythos 5.2, 5.1 and 5, Claude Opus 5.6, 5.5 and 5, Claude Sonnet 5.6 and 5.5, and Claude Haiku 5.5. The list is identical for Claude Models on Google Cloud (Anthropic managed) and Claude Models on Google Cloud (Google managed).